A backend engineer has been added to a staging workspace on Claude Platform and wants a key for it. The workspace role allows two kinds: a personal key or a legacy workspace key. Three roles carry that ability, namely Workspace Admin, Workspace Developer, and Workspace Limited Developer. If the engineer tries the same thing in the Claude Code workspace, the Console won't allow manual key creation, since that workspace gets its keys from Claude Code, which mints one per user at sign-in.